Tray.ai, a plugin in the Claude marketplace that connects Claude to a user's applications, has 700+ connectors according to its listing. The same listing says that the plugin supports complex, multi-step workflows. On the strength of those two features, the listing claims that Tray.ai "can handle virtually any automation your business needs".